# Design note: Claude Code defaults for a Perforce workstation

Our developers install Claude Code through Homebrew on macOS or WinGet on Windows, keep their code in Perforce, and write their own mods. We set three environment variables in each person's `~/.claude/settings.json`, where they apply every time `claude` runs.

```json
{
  "env": {
    "CLAUDE_CODE_PERFORCE_MODE": "1",
    "CLAUDE_CODE_PACKAGE_MANAGER_AUTO_UPDATE": "1",
    "CLAUDE_CODE_PLUGIN_DIR_WATCH": "1"
  }
}
```

## Write protection

Files synced from Perforce lack the owner-write bit until someone opens them with `p4 edit`. `CLAUDE_CODE_PERFORCE_MODE` makes the Edit, Write and NotebookEdit tools check that bit on the target file. When it is missing, the tool fails and returns a `p4 edit <file>` hint. We want this because it prevents Claude Code from going around Perforce change tracking.

## Upgrades

`CLAUDE_CODE_PACKAGE_MANAGER_AUTO_UPDATE` permits Claude Code to run the package manager's upgrade command in the background once a new version is available. Homebrew and WinGet installations are the ones it applies to. A developer who installed through another package manager will still be shown the upgrade command and has to run it.

## Mod reloading

By default, a mod in a skills directory reloads on code changes in any session that takes more than one prompt, including non-interactive ones, but a mod in a `--plugin-dir` directory reloads only in an interactive terminal session. We test `--plugin-dir` mods non-interactively too, so we set `CLAUDE_CODE_PLUGIN_DIR_WATCH` to `1`, which gives them the skills-directory behavior. A value of `0` would disable reloading everywhere. The variable requires v2.1.287 or later.